**Which `anthropic-beta` header wins in `@anthropic-ai/sdk`**

A caller of the Anthropic TypeScript SDK who sets an `anthropic-beta` header explicitly gets that header, because it takes precedence in the merge. For `parse`, the string `structured-outputs-2025-12-15` is added by the method itself. According to the CLAUDE.md of anthropics/anthropic-sdk-typescript, the caller's precedence comes from merge order: the last thing merged is `options.headers`.